A story-writing tool has a "try a darker version" button that branches the chat. Its developer copies the history and rewrites the system prompt for the branch, and the request can fail with a 400 error.

With preserved thinking on the Claude API (Claude Fable 5.2 is one supported model), editing `system` can invalidate the thinking blocks already in the history. A fork should share its past unchanged. Write the branch's instruction into its first new user message, or, on a model that accepts system messages, into a `role: "system"` message placed after that user message:

```json
[
  { "role": "user", "content": "Continue from chapter three." },
  { "role": "system", "content": "This branch uses a darker tone." }
]
```

These go at the end of the copied `messages`. Thinking blocks can't be transplanted into a conversation whose history differs. To seed such a conversation, begin it with a summary.